Claude had been filing tickets in a property manager's maintenance system without trouble. An admin then added the system's host to an approved list, and ticket creation stopped while lookups kept working.

The approval was a Claude Tag allow entry, a Bundle rule managed through the Claude Tag API (beta, Claude Enterprise only). Until then, only the Anthropic-hosted environment's network access setting permitted those requests. An allow entry created without `methods` restricts its hosts to `GET`, `HEAD` and `OPTIONS`. A `POST` to such a host is refused unless a different allow entry or a credential matches it.

Updating the entry's methods restores ticket creation. In the Python SDK:

```python
client = anthropic.Anthropic()

client.beta.organization.claude_tag.bundles.domains.update(
    "apr_01Tk7mWb4XcQ9dF2yLs8Vn3e",
    bundle_id="capp_011CZkZjLP1cWxj5EtMmdgbq",
    match={"methods": ["GET", "HEAD", "OPTIONS", "POST"]},
)
```

The list sent replaces the stored list, so it repeats the three defaults.